Minimum cacheable prefix sizes, below which Claude prompt caching silently stores nothing, fall into four tiers:

- **4096 tokens:** Opus 4.6, Opus 4.5, Haiku 4.5.
- **2048 tokens:** Opus 4.7, Mythos Preview, Haiku 3.5.
- **1024 tokens:** Opus 4.8, Claude Sonnet 5, Sonnet 4.6, Sonnet 4.5, Opus 4.1, Opus 4, Sonnet 4.
- **512 tokens:** Claude Opus 5.6, Opus 5.5, Opus 5, Fable 5, Mythos 5, Fable 5.1, Mythos 5.1, Fable 5.2, Mythos 5.2, Sonnet 5.6, Sonnet 5.5, Haiku 5.5. Check the prompt caching docs before relying on their values.